Portfolio-rebalance-review, a skill in Anthropic's Claude for Financial Advisors plugin, makes no suitability or legal determination. It surfaces drift (how far the allocation sits from its targets), tax impact and what each proposed change addresses, all for the advisor to weigh. The instructions tell Claude never to state that a portfolio is or isn't suitable. For that reason, each risk and drift figure in the review is described as within or outside a reference, not as good or bad.